Mei, a freelance web developer, has a free afternoon and wants to watch an agent write an app on its own. She would rather not launch something that keeps going indefinitely on her first try.

She is using the Autonomous Coding Agent Demo from Anthropic's claude-quickstarts repository, a harness for long-running autonomous coding with the Claude Agent SDK. The standard way to start it names a directory for the project:

```bash
python autonomous_agent_demo.py --project-dir ./my_project
```

Run like that, the number of agent iterations is unlimited by default. For testing, Mei adds `--max-iterations 3`, which limits the number of iterations to three:

```bash
python autonomous_agent_demo.py --project-dir ./my_project --max-iterations 3
```

Even the capped run needs some patience, since the first session takes several minutes and each later coding iteration can take 5-15 minutes depending on complexity.